**How do I tell Claude which Slack channels to do on-call work in? One of ours is private.**

During Claude Tag on-call setup at `claude.ai/oncall` (Team and Enterprise plans), you can name channels directly, set a channel-name prefix such as `incident-` so Claude joins matching public channels automatically, or do both.

For your private channel, go to that channel in Slack and type:

```
/invite @Claude
```

A prefix never adds Claude to a private channel, so the invite is the way in. The same command adds Claude to a channel that matches your prefix but that Claude didn't join on its own. Claude won't work in channels your organization has turned off or blocked by name.